Your own certificates solve a specific access problem for MCP tunnels in Claude Enterprise: a deployment that can't be handed a setup token, or that can't be allowed to reach `api.anthropic.com`. You create the certificate authority (CA), and an Owner or Primary Owner adds it in claude.ai. The tunnel stack then needs neither the setup token nor that API access, although it does need a connect token.